**Q: While counting model requests, I found one extra on a subagent's thread that I never triggered. Is that a bug?**

It can be expected behavior. In Claude Managed Agents (beta, header `managed-agents-2026-04-01`) with async tools, a subagent may read a script's output and then wait, sending no reply to the primary thread. The server can remind the subagent to reply. It does so once, and that reminder adds a model request.

Timing on the primary thread follows a related rule. The subagent's final reply is held until the subagent's turn ends. This doesn't force silence in the meantime, because the subagent is able to send a message earlier than its final reply.